# On-call handoff: two failure spikes in the last week of the month

The service bills customers through linked billing, a beta feature of the Claude API that charges an app's requests to a customer's Claude organization. The outgoing engineer left these notes.

**Tuesday: a short burst of 503 `overloaded_error`.** The Claude API couldn't confirm whether it could bill the customers, so it neither served nor billed those requests. We retried with backoff and waited at least the `retry-after` time whenever a response had that header. A request that doesn't bill a customer can get the same error, in that case because the Claude API can't read our own organization's billing settings.

**Friday: 429 `enforced_spend_limit_reached`, still ongoing.** Our organization reached the monthly spend cap of its usage tier. Three things to know:

1. Retries are switched off for this code, because sending the request again doesn't help.
2. Rerouting requests so that we pay for them was proposed and dropped. It doesn't help either.
3. One customer offered to raise the spend cap that they set for our app. We declined, because their cap isn't the cause and they can't fix this.

The two ways out are a higher monthly spend cap, which we have requested, and the start of the next month in UTC.

**Don't confuse this with the customer-side refusal.** When a customer's cap for our app, their organization's monthly spend limit or their credit balance blocks a request, the response is a 402 `linked_organization_spend_limit_reached`. It doesn't say which of the three applies, so someone with the Admin or Billing role at the customer checks them in the Claude Console.